**When pass or fail can't capture "too stiff"**

Owen writes marketing copy with a Claude Code skill, a `SKILL.md` file that describes his brand's voice. The automated checks pass, yet some drafts read like legal notices. He jots his reactions in a scratch file and then has to explain them again before each revision.

The skill-creator plugin for Claude Code includes a review viewer for this kind of judgment. It opens an HTML report where Owen inspects each output and records qualitative feedback. The next iteration reads that feedback, so a note like "second paragraph is too formal" carries into the following round.

The viewer sits alongside the plugin's grading, which writes pass or fail with evidence for each assertion to `grading.json`. To use it, Owen installs the plugin and asks Claude to evaluate the skill with skill-creator. In a terminal session, the install command is:

```text
/plugin install skill-creator@claude-plugins-official
```